Shared request-building code that always attaches `temperature`, or sometimes adds `top_p` or `top_k`, needs those fields stripped before an upgrade of the Claude Messages API version. Any one of the three is enough to make the call fail with a 400 error, whichever Claude model it targets. The removal came with API version `2026-10-21`, the value sent in the `anthropic-version` header.